Teaching AI Fluency, the Claude Academy course that prepares faculty and instructional designers to teach and assess AI fluency, has a listed length of 4.5 hours and includes 1 quiz. Once learners finish the course, they have the opportunity to take a final assessment and earn a completion badge.